**Q: Which tabs should I expect from the eval report for my Claude app before the first hill-climbing round has run?**

In the full viewer, expect two: Evals and Transcripts. The report builder comes in full and lite versions, and you can run it on the flow directory as soon as the baseline (the unmodified app's run) is finished. At that point only a single variant is on disk, meaning just `baseline/`, or no `_state.json` yet. Under that condition the full viewer hides the Summary tab automatically, since it has nothing to compare. Summary appears once a second variant exists.